The on-demand `compaction` block (Claude API beta `compact-2026-09-04`) is not tied to the model that wrote it: any model supporting the beta accepts it. The thinking in the kept turns, which are the unsummarized turns following the block, has a narrower rule. It verifies only on a model that can read that thinking, so a model change after compaction can keep the summary valid while the kept thinking fails to verify.